OperationOutcome, the FHIR resource used for error responses, has two sets of values listed in the resource examples reference of the `fhir-developer` skill in Anthropic's Claude for Healthcare plugin. The severity values are `fatal`, `error`, `warning` and `information`. The code values are `invalid`, `required`, `value`, `not-found`, `conflict`, `exception`, `processing`, `security` and `business-rule`. They fill the `severity` and `code` fields of each entry in the `issue` array.